`mcp_servers` is an array in the example response of Get Agent (Amazon Bedrock), the beta Claude API endpoint that retrieves a Managed Agents agent. It lists MCP (Model Context Protocol) servers. The single entry in the example has the type `aws_agentcore_gateway`, the name `example-mcp` and a `gateway_arn`:

```json
"mcp_servers": [
  {
    "gateway_arn": "arn:aws:bedrock-agentcore:us-east-1:111122223333:gateway/example-gateway-a1b2c3d4e5",
    "name": "example-mcp",
    "type": "aws_agentcore_gateway"
  }
]
```